**A software question answered with medical text**

Someone asks a RAG (Retrieval Augmented Generation) application on the Claude API, "How many bugs did engineers fix this year?" and gets information about medical research. The document does have a software engineering section, but its medical research section also uses the word "bug" with another meaning, and that passage was put into the prompt. This mix-up is an example of what poor text chunking can cause, where chunking is the step that divides a document into pieces for retrieval.